The acknowledgment letter is Step 5a of the `dsar-response` skill in Anthropic's privacy-legal plugin. Its target is same-day to 3–5 days after a Data Subject Access Request (DSAR) arrives, always well inside the regime's statutory window. The letter confirms receipt, states what the controller understands the request to be, gives the response clock and target date, and asks for any identity-verification material still outstanding. It contains no substantive disclosure. The skill calls a prompt acknowledgment the first regulator-visible signal that the DSAR process is working and says it lowers the risk of a duplicate request or early complaint.